**On-call runbook: sorting thinking-related 400s from the Claude API**

An alert reports a 400 on a request that involves thinking. Work through these steps in order.

1. **Check the model.** For an older model using extended thinking (Claude Opus 4.6 or earlier), compare the two token numbers. `budget_tokens` must be smaller than `max_tokens`; an equal or larger budget is a mistake.

   ```
   thinking: budget_tokens=10000, max_tokens=1000   -> error
   thinking: budget_tokens=10000, max_tokens=16000  -> accepted
   ```

2. **Look for the signature clause.** On Claude Fable 5.2 and 5.1, Claude Mythos 5.2 and 5.1, Claude Opus 5.6 and 5.5, and Claude Sonnet 5.6, the message may contain ``Invalid `signature` in `thinking` block``. Read the whole message, because that clause alone is ambiguous.

3. **Read the sentence after it.** "The block is bound to a different conversation" means the history was edited after the thinking block was produced. If that sentence is absent, the signature was tampered with. That case is a 400 under every `prefix_mismatch_behavior` setting, so changing the setting will not resolve it.

4. **Record the details of a history edit.** The prefix `messages.N.content.M` points to the failing block. The message proposes two remedies: remove the block, or set `thinking.block_binding.prefix_mismatch_behavior` to "drop_block". When the request lacked the beta header that this field needs (`thinking-binding-controls-2026-08-01`), an extra sentence names it. Another sentence may name the first message that changed; copy it into the ticket when present.

5. **Note which call failed.** `count_tokens` can return the same "bound to a different conversation" 400, so the alert may come from a token-counting step that runs before any generation request.